A quality assurance lead at a subscription business reviews how support conversations go, and he wonders whether a tool for customer interaction data is meant for people like him or only for analysts who write queries.

The InfiniteWatch MCP connector in the Claude marketplace is aimed at authorized sales, customer support, QA (quality assurance), CX (customer experience) and operations teams, so his role is on the list. The word "authorized" matters: the connector is for team members who have been given access.

He doesn't need a query language. People on these teams use InfiniteWatch MCP by asking natural-language questions, such as a plain question about the top issues customers raise, and they do so without leaving Claude.